**sandbox-runtime and the shared host kernel**

sandbox-runtime, Anthropic's lightweight isolation tool for Claude Code and Agent SDK agents, doesn't give sandboxed processes a kernel of their own. They share the host kernel, which is a difference from VMs. A kernel vulnerability could therefore, in theory, let code escape the sandbox. Some threat models can accept that risk. A deployment that needs kernel-level isolation should use gVisor or a separate VM.